A secret placed in a request header value and saved in the Enterprise Admin Console would end up stored by Anthropic, which is why administrators should keep secrets out of request headers. Every saved header value belongs to the Claude Desktop configuration, the organization-wide and per-group settings that Anthropic holds and delivers to users' apps. Only one kind of credential has a field intended for it there: a Google Desktop-app OAuth client secret.